Clients of an event-catering planner on Claude Sonnet 5.5 tend to vanish near the beginning, to confirm a headcount, and then chat without stopping. The developer expected those absences to inflate the bill and cannot find the damage.

An expired 5-minute prompt cache entry on the Claude API costs a rewrite of the prefix, the repeated opening part of the prompt, at whatever size it has reached. Early pauses hit small prefixes. Anthropic saw this on its triage job with Claude Sonnet 5.5: with 5% of turns paused, the pauses fell on small prefixes, and the 5-minute setting ranged from 2% less to 12% more than the 1-hour setting over three runs. Re-billing those sessions' own tokens at 1-hour prices put the 5-minute setting only about 1% higher. When choosing a duration, record the context size at each long pause along with the number of pauses.